**I'm allocating buffers for Zoom raw video. Is one and a half bytes per pixel enough for a whole frame?**

Yes. A YUV420 (I420) frame, the raw video format of the Zoom Windows Meeting SDK, takes `width * height * 1.5` bytes. The Y (brightness) plane is full resolution, and the U and V (color) planes are each half the width and half the height, which makes each a quarter of the Y size. The Zoom plugin's raw video capture guide gives these sizes:

```cpp
size_t ySize = width * height;
size_t uSize = (width / 2) * (height / 2);  // width * height / 4
size_t vSize = (width / 2) * (height / 2);  // width * height / 4
size_t totalSize = ySize + uSize + vSize;   // width * height * 1.5
```

The layout order is Y first, then U, then V.